Every time the engineering leads change their minds about what Claude Code may do, Marek edits an Ansible playbook and waits for it to reach each developer's machine. His company uses Claude Code through Claude Console/API, and he wonders whether an admin screen could do the job.

Claude Console/API has no native UI for enforcing Claude Code policies. Settings there must be pushed to developer machines through device management (MDM) tools such as Jamf or Intune, or through config management such as Ansible or Puppet, which is what Marek already does. Claude Enterprise provides the screen he wants: a native UI for setting the allow and deny rules of `managed-settings.json`, which control which tools Claude Code can use. After a migration to Claude Enterprise, Marek can set those rules in that UI.